At a subscription software company, finance and sales each ask Claude for monthly churn and get different numbers, because the queries differ. The analytics lead, Hye-jin, keeps approved queries in a shared note that few people consult.

Certified queries, a Claude Data beta feature, addresses this. Its setting controls whether users can certify queries so that Claude reuses them across the organization. An admin finds it in Organization settings > Artifacts, under Data in Templates, where it is visible only while Data is on. It is on by default on Team plans and off by default on Enterprise plans. When turning it on, the admin picks the marketplace and plugin that store the certified queries.

That choice needs care. Clearing it makes existing certifications go away, and they come back if the same plugin is selected again.